"Summarize this, keep it useful" is the whole instruction that Hannah, a support operations analyst, sends to Claude above a pile of pasted tickets. The summaries vary in length and tone, and she keeps fixing them by hand. Her company reaches Claude through Google Cloud's Vertex AI.

The place to learn better instruction writing is the "Prompt engineering techniques" module of the Claude Academy course "Claude with Google Cloud's Vertex AI". After an introductory lesson on prompt engineering, it teaches four techniques: being clear and direct, being specific, structuring prompts with XML tags, and providing examples.

Hannah's vague one-line request points to the first two lessons. Her jumble of instructions and pasted tickets points to "Structure with XML tags", and her hand-corrected summaries could serve as material for "Providing examples". The module finishes with a quiz.